A travel agency's booking agent launched with tools that only look up itineraries. Months later, a colleague adds a cancel-reservation tool to the shared tool gateway. The agent's developer assumes the new tool can't run unsupervised, since she never reviewed it.

In Claude Managed Agents on Amazon Bedrock (beta), MCP tools come from an Amazon Bedrock AgentCore Gateway, and an MCP toolset's permission policy also covers tools that its gateway adds later. The policy is the rule for whether calls need approval. If the toolset is under `auto`, the default where available, the cancellation tool can run without approval.

When a person must approve the toolset's calls, set the following on its `default_config.permission_policy` and on each `configs` entry that names another policy:

```json
{"type": "always_ask"}
```

The toolset's policy then makes calls to later additions wait for approval too.